**Where message content classes, `ClearAt`, and `OutputConfig` live in C# v13**

When C# code for the Claude API moves from SDK v12 to v13, which sends API version `2026-10-21`, references to the class holding message content need a new name. The words swap places: write `MessageContentParam` where the code said `MessageParamContent`, and `BetaMessageContentParam` where beta code said `BetaMessageParamContent`.

Setting `ClearAt` or `OutputConfig` is possible on only one kind of message in v13, the beta system message. Code that uses either property has to work with `BetaSystemMessageParam`.